**How to export every page of the legacy per-user usage report**

This procedure applies to `GET /v1/organizations/analytics/user_usage_report`, the legacy Claude Enterprise per-user token report, and it requires an API key with the `read:analytics` scope. An integration being built today should call `GET /v1/organizations/analytics/usage` instead.

1. Send the first request. The `anthropic-version` header is optional.

```bash
curl -G https://api.anthropic.com/v1/organizations/analytics/user_usage_report \
    -H 'anthropic-version: 2026-10-21' \
    -H "Authorization: Bearer $ANTHROPIC_API_KEY" \
    -d 'starting_at=2026-09-01T00:00:00Z' \
    -d 'ending_at=2026-10-01T00:00:00Z'
```

2. Read the envelope. Besides the rows in `data`, the response returns `data_refreshed_at`, `has_more`, `next_page` and `organization_id` (the ID of the organization).

3. Check `data_refreshed_at`, the RFC 3339 timestamp of the export that served the response. Anything past this watermark is incomplete, so set `ending_at` to that value or earlier for stable results. A null watermark means that no export yet covers any part of the requested range, and `data` is then empty.

4. While `has_more` is true, repeat the request with the opaque `next_page` cursor as the `page` parameter and leave all other parameters unchanged. When `has_more` is false, `next_page` is null and the export is finished.

5. Handle HTTP 410. A cursor can expire after the underlying data refreshes, and the request then returns that status. Start again from the first page.

6. Plan a later rerun. Data is typically refreshed every 4 hours, and values can be revised as late events arrive and reconciliation runs. Revisions continue until about 7 days after the end of the calendar month in which the usage falls. Values for October 1, for example, can change until about November 7.